**`coordinator` and workflow runs are incompatible**

`{"type": "coordinator", "agents": [...]}` is the older form of the `multiagent` field in Claude Managed Agents (beta). An agent configured this way delegates to the agents in its list and to no others, and it cannot start workflow runs, the background jobs that run many agents in phases. Gaining that ability means changing the type to `multiagent_20261001`. On Amazon Bedrock the change is impossible, because `coordinator` is the only type accepted there.